So at Mercado Libre, does Claude just explain the financial results on its own and that's the final word?

No. Claude writes the first draft, and people check it. According to Anthropic's case study, Claude is grounded in Mercado Libre's business context, so it drafts the first explanations for why results moved. Mercado Libre's business and finance teams then validate those explanations. The case study describes this as part of the finance team's adoption of Claude Cowork.